Claude Enterprise applies a customer-managed encryption key (CMEK), meaning a key kept in the customer's key management service, at the organization level. The key is added to the organization, whereas Claude Platform attaches it to a workspace. Once it has been added, the Claude Enterprise organization has no way to change to another key and no way to stop using CMEK within that organization.